**Q: Doesn't writing to Claude's prompt cache cost extra? I'm wondering how much traffic I'd need before caching my tool definitions is worth it.**

It does cost extra. A cache write, the step that stores your tool definitions for reuse, is priced 25 percent above base input pricing.

You need very little traffic to recover that. The markup pays back on the second request that hits the cache, because prompt caching reduces what you pay for the cached tokens on subsequent requests. For a high-volume agent on Claude Platform, a reasonable starting point is to enable prompt caching on tool definitions right from the beginning. It fits best when those definitions stay stable across many requests.